An artifact in Claude, such as a tracker built from a team doc, stays open to revision after Claude first creates it. The user continues in the chat and asks for changes to the artifact itself or to how it works. One example request is "Add color-coded status labels to any task that's slipping or overdue."